**Two limits on the input set of a Claude app eval**

An eval for an application built on Claude consists of input cases, a way to run the app on each one, and a grader for the outputs. The number of cases has to satisfy two separate limits.

The first limit is what a person can read and what a score can bear. For a first eval, the target is roughly fifteen to a hundred inputs. Below fifteen, each case carries so much weight that one flaky case, meaning one that passes on some runs and fails on others, swings the overall score. Starting modestly costs little, since more cases can be added at any time.

The second limit applies when the eval will drive hill-climbing, the practice of changing the app round after round and keeping what raises the score. Reviewability is then no longer the only test of size. The set also has to be large enough to reveal the change that the team hopes to detect.

The tool for that judgment is the noise floor, the movement in a pass-rate that can come from chance alone. With n cases each run reps times, it is approximately:

```
noise floor ~ 1/sqrt(n·reps)
```

Twenty-five cases run twice give 50 observations and a floor of about ±14 points. A set of that size sits comfortably within the range for a first eval, yet a gain of a few points would disappear inside its noise.

Because the formula depends on the product of cases and repetitions, a team can reach the same resolution in two ways. It can collect fifty or more inputs and set aside a random held-out slice, or it can keep a smaller set and run each input more times.